**Minimal working snippet for per-customer attribution, Python SDK, Claude Opus model?**

Here is one that registers a customer as a user profile (the Claude API's record of an end customer) and sends an attributed message to `claude-opus-5-6`. `client` is your Python SDK client.

```python
profile = client.user_profiles.create(
    name="Example Corp",
    access_type="passthrough",
    external_user_details={"reference_id": "cust-123"},
)
message = client.messages.create(
    model="claude-opus-5-6",
    max_tokens=16000,
    messages=[{"role": "user", "content": "Hello"}],
    user_profile_id=profile.id,
)
```

The value `"passthrough"` suits a customer that buys API access from you; omit `access_type` for one that uses your product, and it defaults to `application`. Authenticate with a Developer API key or a `workspace:developer` token, since an Admin API key isn't accepted here. In production, create the profile once and store its ID, as the create call isn't idempotent.